**What the MCP SDK beta milestone covers**

The SDK beta milestone in SEP-3398, a Model Context Protocol (MCP) process proposal accepted 2026-10-14, applies to the features that the MCP SDK tiering policy requires. It does not widen that policy: experimental features and extensions do not become mandatory for Tier 1 SDKs because of the beta. SDKs in other tiers are encouraged to join the milestone, and they continue to follow the tier commitments they already have.